The developer of a book club app wants members to arrive in the video room with the camera on and the microphone silent, and he is looking for where those choices go in his Flutter code. The Flutter Video SDK example in the Zoom plugin for Claude (`partner-built/zoom-plugin` in `anthropics/knowledge-work-plugins`) passes audio and video settings to `JoinSessionConfig` as Dart maps, which are key-value literals in braces:

```dart
final joinConfig = JoinSessionConfig(
  sessionName: 'my-session',
  token: '<VIDEO_SDK_JWT>',
  userName: 'Mobile User',
  audioOptions: {'connect': true, 'mute': true},
  videoOptions: {'localVideoOn': true},
);
```

The `audioOptions` map has two keys, `'connect'` and `'mute'`, and both are set to `true`. The `videoOptions` map has a single key, `'localVideoOn'`, also `true`. Because both maps are part of the config, these settings are chosen before the app calls `joinSession`.